**"Skip all approvals" in Claude in Chrome**

"Skip all approvals" (Skip), formerly called "Act without asking," is one of three permission modes in Claude in Chrome, which is available on Pro, Max, Ultra, Team, and Enterprise plans. In this mode Claude doesn't pause to ask you, and nothing checks its actions automatically. The exception is a connector tool you've set to "Always ask." Claude is built to ask before each use of that tool, though a scheduled task may finish without it. Use Skip only when you completely trust every action, connector, file, app, and anything else involved in the task.